**Seeing slash command use and effort levels in telemetry**

A platform lead builds dashboards of her team's Claude Code usage. She wants to learn which typed shortcuts get used and how spending splits by how hard the model works, and so far she has relied on surveys.

Claude Code's OpenTelemetry output, its stream of monitoring events and metrics, gained both details in 2.1.117 (April 22, 2026). For slash commands, `user_prompt` events began including `command_name` and `command_source`. An `effort` attribute was added to `cost.usage`, `token.usage`, `api_request`, and `api_error`, present when the model supports effort levels.

One exception affects her team's own commands: names of custom and MCP (Model Context Protocol) commands are redacted unless this variable is set:

```bash
export OTEL_LOG_TOOL_DETAILS=1
```

With it set, she can group prompts by `command_name` and costs by `effort`.